**Q: Aren't Claude's "Analytics APIs" and the "Usage and Cost Analytics API" just two names for one thing?**

They are separate, and they answer different questions despite the shared word.

Choose the Usage and Cost Analytics API when the report is about token usage and cost. It works for either kind of Claude organization: Claude Console, for building with the Claude API, or Claude Enterprise, for Claude apps such as claude.ai.

Choose the Analytics APIs when the report is about Claude Code use, or about how people use Claude in Claude Enterprise.

So "how many tokens did we use, and what did they cost?" goes to the Usage and Cost Analytics API, while "how are our Enterprise members using Claude?" goes to the Analytics APIs.